**Tracking chats, projects and artifacts in a Claude organization**

Per-project counts of users, conversations and messages exist only for classic projects. Work in the new version of projects gets no per-project breakdown in the dashboard and is counted under the product it bills to. For chats, projects and artifacts alike, a Claude Team or Enterprise organization can see daily counts and the share of users with at least one. Top members are listed for chats and projects, the top 10 users are listed for artifacts, and chats also have totals. The page holding these metrics is Analytics > Claude Chat.